**Q: Nobody preconfigured my laptop. What should I request from the team that runs our LLM gateway so I can set up Claude Code myself?**

Ask for two items. The first is the base URL of the gateway, the proxy your organization runs between Claude Code and the model provider; it goes in `ANTHROPIC_BASE_URL`. The second is a credential, which can arrive as a key or token string, or as a command that fetches one. Every gateway connection needs both.

It also helps to ask what kind of credential it is. A bearer token belongs in `ANTHROPIC_AUTH_TOKEN`, an API key in `ANTHROPIC_API_KEY`, and a credential that rotates or lives in a vault calls for an `apiKeyHelper`.